**We run some endpoints with strict tools and some without. Can one truncation rule cover both?**

The retry trigger differs. A Claude Messages API response cut off at the request's token limit has `stop_reason: "max_tokens"`, and an incomplete tool use block can only be obtained in full by retrying with a higher `max_tokens`. Without strict tools, check the last block first, as in this Python:

```python
if response.stop_reason == "max_tokens":
    if response.content[-1].type == "tool_use":
        response = client.messages.create(
            model="claude-opus-5-6",
            max_tokens=4096,
            messages=messages,
            tools=tools,
        )
```

With strict tools, skip that check and retry after every `max_tokens` stop, because the response can leave out the cut-off call. Requests that enable Resumable Messages (beta) follow that feature's steps instead.